A quote reading only *$14,720* is useless to an estimator, who cannot trust it or defend it to a customer. The same total explained as *$14,720, of which $6,100 is material at the price we paid on PO-8841 in June, plus 8% scrap allowance* can go to a manager with no re-derivation needed. Anthropic's Claude for Manufacturing plugin uses this illustration to explain why each quote line shows where its number came from and what it assumes, a principle its `quote-build` skill calls "cost basis shown".